Beatriz manages the cloud budget for a research software group whose engineers share one Anthropic workspace. One of them has deployed the Vercel self-hosted sandbox quickstart from `anthropics/claude-quickstarts`, and she asks who can cause charges on the group's Vercel account.

The quickstart gives a direct warning: anyone who can create a session in your workspace with the self-hosted `environment_id` gets a Vercel Sandbox on your Vercel bill. In its words, "The environment is the unit of trust." A self-hosted environment is a work queue, and the webhook function creates a sandbox for the sessions it claims from that queue. A session is created against the environment with a command that begins like this:

```sh
ant beta:sessions create --agent "$agent" --environment-id "$environment"
```

Beatriz's list of people who can trigger sandbox costs is therefore everyone able to create such a session in the workspace.